During review of a pull request for a translation agency's job-assignment agent, a senior engineer stops at one line. The author fills in the approval reply with an identifier beginning `toolu_`, assuming that the field's name calls for it.

That is a common slip with Claude Managed Agents. When a tool call waits for permission (`evaluated_permission === 'ask'`), the client answers with a `user.tool_confirmation` event, and its `tool_use_id` takes the ID of the tool-use event itself. That value is `event.id` on the `agent.tool_use`, `agent.mcp_tool_use` or `agent.custom_tool_use` event, and it typically looks like `sevt_...`. A `toolu_...` ID is the wrong value. The corrected TypeScript SDK call reads:

```ts
await client.beta.sessions.events.send(session.id, {
  events: [{
    type: 'user.tool_confirmation',
    tool_use_id: event.id, // typically sevt_..., not toolu_...
    result: 'allow',
  }],
})
```

If the project manager approves later from a queue, the app should save `event.id` with the pending item.